Set Workspace Rate Limits, the Claude API's beta organization endpoint for workspace overrides, accepts a `value` that is higher than the organization's own limit and stores it. The organization limit still applies, however, so the lower of the two numbers is the one enforced. A workspace override therefore cannot lift a workspace past what the organization itself is allowed.